When a screenwriter archives a project in a script-feedback tool, the app erases its own database row and assumes the draft it uploaded to Claude vanishes too. Weeks later the developer lists the uploads and finds every old draft still there.

That is how the Claude Files API works: files persist until they are deleted or until their optional expiry. Removing one takes an explicit call, which in the TypeScript SDK is `client.files.delete()` with the file ID:

```typescript
import Anthropic from "@anthropic-ai/sdk";

const client = new Anthropic();

await client.files.delete("file_011CNha8iCJcU1wXNR6q4V8w");
```

The archive handler should run this before discarding the stored ID. Deleting is free. An expiry can alternatively be set at upload with `expires_in_seconds`, though it is not a guaranteed-deletion control. The method needs SDK 0.119.0 or later and no beta header; Amazon Bedrock and Google Vertex AI lack the Files API.